**Proposal review: "revoke whatever doesn't print" for Claude Enterprise MCP tunnels**

*Proposed rule.* When a compromise response calls for checking an MCP tunnel in Claude Enterprise, the engineer prints the certificate authority (CA) fingerprint of each install, and every certificate on the tunnel's page without a printed match is revoked.

*Verdict.* Rejected, with four comments.

**1. Printed output is only the start of the list.** A proxy can use an old CA that the command doesn't print. If an install that has ever connected to the tunnel prints nothing, or prints a fingerprint that an Owner can't find under **Certificates**, the old fingerprint from your records has to be added.

**2. CA history is ignored.** After a replacement that failed or is unfinished, or after a CA was lost, the old server certificate might still be served, including by a proxy on an added host. The old CA's recorded fingerprint belongs on the list then. Revoking a CA that an install still uses makes that install's requests fail immediately.

**3. There is no path for a missing record.** A CA without a fingerprint can account for one certificate, whether it is the old CA or the new one. This needs three things at once: one of the cases for an additional CA applies (those above, or a return to the old CA), a running proxy might still serve the CA, and nobody recorded the fingerprint. The Owner then revokes no certificate on the tunnel.

**4. The Owner is missing.** The engineer prints fingerprints, but an Owner helps to add the other CAs and makes the final comparison against **Certificates**. The proposal also never looks at tokens, and the Owner checks each one.